# How to install and tailor a marketplace plugin in Claude Cowork

A plugin is a package of skills, together with the connectors and subagents they depend on, built around a job. These steps take one from the Anthropic marketplace and fit it to your team.

## Install it

1. In Cowork, open **Customize → Plugins**.
2. Browse for the plugin that matches your work.
3. Click **Install**.
4. Approve the connectors that the plugin uses.

The plugin's skills are available immediately.

## Expect a generic version

Treat what you installed as a strong default and not a final answer. The skills and connectors inside a marketplace plugin follow a generic version of the workflow, while your team has templates, definitions and steps of its own. You can shape any installed plugin to match them.

## Customize it

1. Return to **Customize → Plugins → [Plugin name]**, choosing the plugin you installed.
2. Click **Customize**. A new Cowork task opens, in which you and Claude tailor the plugin together.
3. Give Claude a starter prompt. You can direct it to specific assets, share context, or upload the examples you want it to use as a base.

A legal team, for instance, could supply three real documents and name the skill that should change:

```
Here are our last three red-lined NDAs. Update the /nda-triage skill in this plugin so the format and tone match these.
```

Claude adapts the plugin in place, updating it so that it is true to your team's context.